Insights, strategy, research, marketing, and consulting professionals are the intended audience for one of the market intelligence connectors in the Claude marketplace. Its listing names these five fields as the ones it was designed for. The connector is Euromonitor Passport, which gives Claude access to global market intelligence from Euromonitor International for users who hold an active Passport subscription.